To spare colleagues from repeating a question that Claude has already answered, ask it where they can see the reply. With Claude Tag, that place is a public channel, because everyone there can read what Claude wrote. The same question sent by direct message (DM) produces an answer that only the sender has.